**When server evaluation hands a Managed Agents call back to you**

Letting the server evaluate tool calls in Claude Managed Agents does not remove the need for approval handling in your client. For some calls the server comes to no determination, and the session stops to wait for your decision. The wait is identical to one caused by `always_ask`, the policy requiring approval of every call, and it ends the same way: you send `user.tool_confirmation` with `result` set to `"allow"` or `"deny"`. This is the "pauses" outcome of the `auto` policy.